A driving-school network spotted a stray credential on Claude's link to its instructor-scheduling server and removed it. The office manager now asks whether the matter is closed.

It isn't. In the Claude Enterprise MCP tunnel check, a certificate or token is unknown when no cluster or host uses it and no Owner recognizes it. The Owner revokes it, with one exception: no certificate on the tunnel is revoked when a certificate authority (CA) with no recorded fingerprint falls under an additional-CA case, such as a lost CA, and a running proxy might still serve it.

Revoked or not, the unknown item leads to the response to a compromised MCP tunnel, which shuts the tunnel down and replaces it. The Owner archives the tunnel under **Organization settings > Tunnels**. Archiving is permanent, and the connectors are added again afterward with new URLs.